**How to rebuild a patch process for speed**

These steps follow the patching project in "Seven security projects for defenders to start now," written by Michael Moore, Anthropic's Cybersecurity Lead. His premise is that urging staff to hurry gets few organizations to shorter timelines and that the process has to change.

1. **Assign owners.** Give each repository and asset an owner so that findings reach someone automatically.
2. **Rank by real exposure.** Weigh whether a flaw is exploited and reachable in your environment, drawing on inputs like EPSS and SSVC. A CVSS score should not be the only criterion.
3. **Pre-approve routine classes of change.** OS updates, base image rebuilds, and security fixes to dependencies are examples that can skip slow processes like change boards.
4. **Slow down routine dependency updates.** Pin versions and wait a reasonable period before adopting a new release, so that a compromised package does not ship automatically. Scan dependencies for known risks with a Software Composition Analysis (SCA) tool before upgrading.
5. **Make a bad patch cheap to catch and undo.** Teams hesitate to patch because they fear an outage. Automated tests, canary deployments, and fast rollback address that fear, and a team that can roll back or rebuild quickly can confidently let agents ship more patches.
6. **Check the running system.** In Moore's words, "A closed ticket is not evidence that the vulnerability is gone."
7. **Bring in AI gradually.** AI can deduplicate and validate findings, write missing tests, and propose fixes. Begin with low-risk systems, measure how often the fixes hold, and widen the scope as the evidence supports it.

The post calls the resulting pattern the defender's loop: a one-time investment in a threat model and a sandbox supports a repeating cycle of discovery, verification, triage, and patching.